**I've always used `direct_prompt` to give the Claude Code GitHub Action its instructions. I assume that carries over when I switch to `@v1`?**

The name changes. `direct_prompt` is the beta input, and in v1 you replace it with `prompt`:

```yaml
# beta
- uses: anthropics/claude-code-action@beta
  with:
    direct_prompt: "Summarize the changes in this pull request"

# v1
- uses: anthropics/claude-code-action@v1
  with:
    prompt: "Summarize the changes in this pull request"
```

In v1, `prompt` holds instructions for Claude as plain text or as a skill invocation. It's optional, and a step without it has Claude respond to the trigger phrase, `@claude` by default. While editing the file, also remove the `mode` input and move CLI options into `claude_args`.